# Troubleshooting: "Check which account you're signed in to" After Okta SSO to Claude

**Applies to:** Claude Enterprise plans and Console organizations that provision accounts from Okta through SCIM.

**Symptoms.** A person signing in to Claude sees "Check which account you're signed in to", because the single sign-on (SSO) callback shows a different email than the one they entered at login. In the Claude Code CLI, the same cause produces an email mismatch error during the authentication flow.

**Likely cause.** Okta's SCIM mapping and its SSO claim send emails from different profile fields.

**Confirm it.** In Okta, open Applications → [Claude App] and note two values:

1. Under Provisioning → To App → Attribute Mappings, find the `email` (or `userName`) row. Its Value column holds the Okta expression that SCIM sends.
2. For SAML, go to Sign On → SAML Settings → Edit → Attribute Statements and read the Value of the email attribute. For OIDC, go to Sign On → OpenID Connect ID Token and review the email entry under Claims.

The mismatch is confirmed when the two values refer to different Okta fields.

**Size it.** When most or all provisioned people are affected, the problem is systemic and the fix belongs in the identity provider's SCIM attribute mapping. When only one or two people are affected, the cause lies in those accounts. Open Directory → People → [User] → Profile and compare Login with Email, since a difference between them produces a mapping mismatch.

**Retest Claude Code.** After the mapping is fixed, the records are fully re-synced and any cleanup is finished, have the person authenticate again:

```bash
claude auth login --sso
```

For a Console organization, use:

```bash
claude auth login --console --sso
```

The email should match the person's provisioned seat.